**Where does scan-plugins look for the marketplace file, and what does it compare against to decide what changed?**

Two inputs of the scan-plugins action in anthropics/claude-plugins-community control this. `marketplace-path` names the marketplace file and defaults to `.claude-plugin/marketplace.json`. `base-ref` is the reference that the action compares with to find the external entries that changed, and its default is the PR base, the push `before` commit, or `origin/main`. A repository that keeps its marketplace at `.claude-plugin/marketplace.json` and scans pull requests can leave both inputs out, as the README's example workflow does.